# Reading a null attestation comment in Security posture results

In the Compliance API's Security posture results (`GET /v1/compliance/organizations/{organization_id}/security_posture`), a control entry can carry an `attestation` object with a `comment` field. That field is always `null`. The endpoint returns no comments, including for attestations whose comment is visible on the Security posture page, and the top-level `comments_status` field comes back as either `not_enabled` or `not_permitted`. A report that turns such a `null` into "no comment was left" would therefore be making an unsupported claim.

The purpose of `comments_status` is to say how a `null` comment should be interpreted. The schema defines five values.

* `not_permitted`: the key has neither `read:compliance_user_data` nor `read:org_audit`. All comments are `null`, and so is each `attested_by`.
* `requires_organization_key`: the key was created outside the organization, as a parent organization's key is. Comments are all `null`, and retrying changes nothing.
* `available`: comments were read. Here a `null` means that no comment exists or that it was saved moments ago.
* `not_enabled`: the endpoint does not return comments for this organization.
* `unavailable`: comments could not be read this time. A later request might work, although some causes persist until the customer acts.

The list can grow, and a client should treat any value it does not recognize as `unavailable`.

Of the two values that the endpoint returns, `not_permitted` also explains a missing attester. The `attested_by` object is populated only when the key holds `read:org_audit`, or holds `read:compliance_user_data` alongside `read:compliance_org_data`. Adding one of those arrangements can reveal who attested, but it does not bring back comment text. A key limited to `read:compliance_user_data` cannot call the endpoint at all and receives a 403.